For a four-week lunchtime study group at her logistics company, Priyanka wants one lesson per week on measuring prompt quality, and she has to send out a calendar with titles by Friday.

The first four lessons of Anthropic's prompt evaluations course fit that schedule. The course lives in the `prompt_evaluations` folder of the anthropics/courses GitHub repository and has nine lessons in total. An eval, short for evaluation, measures the quality of a prompt. The opening four lessons are:

1. "Evaluations 101"
2. "Writing human-graded evals with Anthropic's Workbench"
3. "Writing simple code-graded evals"
4. "Writing a classification eval"

Priyanka should keep them in this order, since Anthropic recommends starting with "Evaluations 101" and says that each lesson builds on key concepts from the previous ones. Her group would finish week four just before lesson 5, "Promptfoo for evals: an introduction".